**Who can link limited to your organization**

**Who can link**, a setting of a sign-in-with-Claude OAuth app (beta), causes the "Can't sign in to" message on Claude's approval page for people outside your Claude Console organization when it's limited to that organization. Opening the app to other people is the fix. With Anthropic's approval, anyone can sign in after a few minutes. Without it, only test users can sign in until approval, and members who aren't test users lose sign-in. Add up to 10 of them as test users in the same save to keep them.